An online furniture catalog generates product descriptions with Claude from a nightly PHP job. Years of patches have left it with a home-made helper that builds Amazon Bedrock `InvokeModel` calls by hand, and the new maintainer wants to delete it.

The Anthropic PHP SDK covers this route. Amazon Bedrock's `bedrock-runtime` path, which uses the `InvokeModel` API, is served by `Anthropic\Bedrock\Client`. Two static methods create the client: `::fromEnvironment()` and `::withCredentials()`. The maintainer can use either one, and chooses the first for the nightly job:

```php
$client = \Anthropic\Bedrock\Client::fromEnvironment();
```

One distinction matters during the cleanup. The SDK has a second Bedrock class, `Anthropic\Bedrock\MantleClient`, which is for `bedrock-mantle` and is created with `new MantleClient(awsRegion: ...)`. Since the catalog job uses `InvokeModel`, it needs `Anthropic\Bedrock\Client`.